**Q: I switched my Claude Managed Agents client to the SDK's session tool runner. Does it handle approvals too, so I can delete my event loop?**

Keep the loop. The session tool runner, available in the Python, TypeScript and Go SDKs, executes custom tool calls (tools your application runs instead of Anthropic), but it does not decide approvals. Every `agent.custom_tool_use` event whose `evaluated_permission` is `ask` still needs your own event loop to allow or deny it by sending a `user.tool_confirmation`.

Don't assume this only concerns tools set to `always_ask`. The `auto` permission policy can also come back as `ask` for a given call, so a client with `auto` tools needs that confirmation path as well. The latest SDK holds an `ask` call until your code sends the confirmation.